# Continuous and binary endpoints in the clinical-trial-protocol sample size calculator

The clinical-trial-protocol skill, a Claude Code skill in Anthropic's anthropics/healthcare GitHub repository, drafts preliminary trial protocols for drugs and medical devices. In Step 4 (Protocol Operations and Statistics) it runs `scripts/sample_size_calculator.py`, and the command depends on the type of primary endpoint.

A continuous endpoint, such as a mean change in a score, needs an effect size and a standard deviation:

```bash
python scripts/sample_size_calculator.py \
  --type continuous \
  --effect-size [user provided value] \
  --std-dev [user provided value] \
  --alpha [user provided or 0.05] \
  --power [user provided or 0.80] \
  --dropout [user provided or 0.15] \
  --design [superiority or noninferiority] \
  --output waypoints/02_sample_size_calculation.json
```

A binary endpoint, such as a success rate, swaps those two inputs for a pair of proportions and keeps the remaining flags.

| | Continuous | Binary |
|---|---|---|
| `--type` | `continuous` | `binary` |
| Specific inputs | `--effect-size`, `--std-dev` | `--p1` (control), `--p2` (treatment) |
| Default `--alpha` | 0.05 | 0.05 |
| Default `--power` | 0.80 | 0.80 |
| Default `--dropout` | 0.15 | 0.15 |
| `--design` | superiority or noninferiority | superiority or noninferiority |

The defaults apply only where the user has given no value. Both commands write to the same file, `waypoints/02_sample_size_calculation.json`.

When the script succeeds, the skill has Claude read that file back. Claude takes from it the endpoint type, the per-arm size (n_per_arm), the total (n_total) and the size adjusted for dropout. It also extracts every input assumption: alpha, power and dropout in either case, together with effect_size and std_dev for a continuous endpoint or p1 and p2 for a binary one.